**Our bucket template adds archiving and object lock by default. OK for Managed Agents files?** *Kubernetes on AWS, and storage usually lives in a separate account.*

Both defaults need to change. The bucket that serves as the file store for the Files API on self-hosted Claude Managed Agents (in preview) must not have rules that delete, archive, or lock objects, so strip those from the template. On AWS, the bucket also has to be created in the same account as the server's identity, which rules out your separate storage account unless the identity lives there. Two more requirements apply on Kubernetes whatever the cloud: keep the bucket private, and put nothing else in it.